Getting the behavior of `"omitted"` after asking for status lines means the Claude Messages API couldn't deliver titles for that request. One cause is a request that doesn't stream, since streaming is required for thinking titles, the beta feature that sends short lines about Claude's current work while it thinks. To receive them, stream the call, keep `thinking.display` at `"titles"`, and send the `thinking-display-titles-2026-12-01` beta. The fallback to `"omitted"` applies whenever a request can't get titles.